**How much security log data does Syracuse University handle, and what does Claude have to do with it?**

Syracuse University's security infrastructure ingests roughly a terabyte of log data daily, according to Anthropic's case study on the university. One of Syracuse's projects connects Claude to that infrastructure. Andrew Joncas, the university's Assistant Vice President of Enterprise Data and AI, described the approach this way: "We're just taking all the data, putting AI in front of it, and getting results in minutes." The security work is one of several custom applications that Syracuse's data and AI team has been building on Claude's models and connecting to institutional data, alongside class search and donor reporting.